To make Claude reachable from an Xcode project through Apple's Foundation Models framework, open **File** > **Add Package Dependencies…** and supply the repository URL. A project managed with `Package.swift` gets the same result from this line in `dependencies`:

```swift
.package(url: "https://github.com/anthropics/ClaudeForFoundationModels.git", from: "0.1.0")
```

Either way, the target must then depend on `ClaudeForFoundationModels`, and Swift files need both `import FoundationModels` and `import ClaudeForFoundationModels`. Those steps install Claude for Foundation Models, which is in beta.